**I figured leaving off the end date would return everything up to today, and I want a full quarter. Why won't that work?**

One request to the Usage and Cost Analytics API (beta) can span at most 31 days, on both the usage and cost endpoints. When you omit `ending_at`, it defaults to 31 days after `starting_at` or the current time, whichever is earlier. A start date three months back therefore yields only the first 31 days, while a start date ten days back runs up to now.

For a quarter, send several requests, such as one per calendar month. Because `ending_at` is exclusive, one request's end can be the next one's `starting_at`. Requests that group by claude.ai project or project tag follow their own limits on the range, the time bucket, and `ending_at`.